**Q: Honest design question. The MCP Inspector can auto-detect the protocol era, so why on earth isn't `auto` the default?**

A debugging tool must not probe on its own initiative, so the MCP Inspector defaults to `legacy` (plain `initialize`, no probing). The `auto` era starts with a `server/discover` probe, and that probe causes two problems. It stalls against silent legacy stdio servers, meaning those that predate the 2026-07-28 MCP revision and don't answer it. It also pollutes the recorded transcript, which is the thing you opened the Inspector to read.

Making `auto` and `modern` deliberate choices keeps the Protocol tab faithful: the messages there are what your server would have seen from a client behaving the way you configured it.